**Appending an effort change to a Python message list**

To lower effort in a running Claude conversation from Python, extend the existing history with an empty `system` entry that names the level, and then add the next question. Keep `output_config={"effort": "high"}` if that is what earlier calls sent, and make the call on the SDK's beta messages method.

```python
# messages holds the conversation sent so far
messages.append({"role": "system", "content": [], "output_config": {"effort": "low"}})
messages.append({"role": "user", "content": "Give that draft a title."})

response = client.beta.messages.create(
    model="claude-opus-5-6",
    max_tokens=4096,
    output_config={"effort": "high"},
    messages=messages,
    betas=["mid-conversation-output-config-2026-07-01"],
)
```

This pattern is per-message effort, in beta on the Claude API for select models such as Claude Opus 5.6.